The documentation bundled in a release's archive holds the full rollback steps for a self-hosted Claude Managed Agents server that uses workload authorization grants (WAG). Grants are in beta and let the server trade a signed JWT for an agent's OAuth access token. A rollback involves two releases, and so two archives. The one to open belongs to the release that you are leaving, which is the newer version currently installed, and not the older version that you intend to return to.